A freelance illustrator named Tomás posts tutorials on his own domain and has decided that upcoming lessons should not feed AI training. He wants to know which of Anthropic's crawlers matters for that goal.

The one to restrict is ClaudeBot. It gathers web content that could potentially contribute to training Anthropic's generative AI models, with the aim of making them more useful and safer. When a site restricts ClaudeBot, Anthropic takes that as a signal that the site's future materials should be left out of its AI model training datasets. The signal concerns future materials.

Tomás adds these lines to robots.txt, the file of crawler instructions in his top-level directory:

```
User-agent: ClaudeBot
Disallow: /
```

If his shop or blog sits on a subdomain, he repeats the rule there to opt it out too.